This response shows up in the logs of an internal conversation-search prototype at a travel agency, with a 403 status:

```json
{
  "error": {
    "type": "permission_error",
    "message": "Missing required scopes. Got: ['api:admin', 'read:compliance_activities'] Needed one of: ['read:compliance_user_data', 'read:org_audit']"
  }
}
```

The prototype tried to list chats through the Compliance API with a Console Admin API key, and this `permission_error` is what that combination returns. "Got" lists the key's scopes: `api:admin` and `read:compliance_activities`. "Needed one of" lists what the chat listing accepts: `read:compliance_user_data` or `read:org_audit`.

The remedy is a different key type. The primary owner or an organization owner creates a Compliance Access Key in claude.ai with `read:compliance_user_data`, and the prototype uses that key. A standalone Claude Console organization, which has no parent organization, cannot create a Compliance Access Key.